**An edit here, a deletion there**

Someone removes a memory in the Claude Console while an agent in a self-hosted sandbox is rewriting the same file, and no sync has run in between. Or both sides edit it. Claude Managed Agents (beta) handles these situations under one rule: the memory changed in the store and in the sandbox since the last sync, with a deletion counted as a change. When the store has `access: "read_write"`, your worker picks the outcome the next time it syncs. The term for this state is a conflict.